**Task index: seven Cowork plugins, looked up by the kind of work**

Cowork plugins turn Claude into specialized agents for particular roles. This index sorts tasks from seven of the pre-built plugins that Anthropic added on February 24, 2026.

**Writing and drafting**
- Offer letters and performance reviews are drafted or written with the HR plugin.
- UX copy comes from the Design plugin.
- Standup summaries and postmortems are Engineering plugin tasks.
- Research notes are drafted by the Equity research plugin.
- Process documentation and runbooks belong to the Operations plugin.

**Plans, checklists, and frameworks**
- HR, which supports people operations across the employee lifecycle, builds onboarding plans.
- Design generates critique frameworks and structures user research plans.
- Engineering builds deploy checklists.

**Reviewing, auditing, and evaluating**
- Design runs accessibility audits.
- Operations manages vendor evaluations.
- Equity research parses earnings transcripts.
- Private equity, which supports deal sourcing and diligence, reviews large document sets and scores opportunities against investment criteria.

**Working with numbers**
- HR runs compensation analyses.
- Equity research updates financial models with new guidance.
- Private equity extracts standardized financial data and models scenarios.
- Wealth management helps advisors analyze portfolios, identify drift and tax exposure, and generate rebalancing recommendations at scale.

**Coordinating and tracking**
- Engineering helps coordinate incident response.
- Operations handles change request tracking.